**We set a custom data retention period for our organization, so I figure Claude for PowerPoint follows it. Correct?**

No. Claude for PowerPoint does not inherit custom data retention settings that your organization might have set. Its inputs and outputs are deleted on the backend within 30 days of receipt or generation. Exceptions to that window are outlined in Anthropic's privacy article "How long do you store my organization's data?" One more detail matters: after deletion, data is cached for a number of hours so that users can access context in presentations they recently closed.